Signing a cURL request to Claude on Amazon Bedrock (`bedrock-runtime`) involves AWS SigV4: the flag `--aws-sigv4 "aws:amz:us-west-2:bedrock"`, the access key ID and secret key, and a session token sent as `x-amz-security-token`. The API version goes into the body as `"anthropic_version": "bedrock-2023-05-31"`, while the model, here `global.anthropic.claude-opus-5-6`, sits between `/model/` and `/invoke` in the address. The result is an InvokeModel call:

```bash
curl https://bedrock-runtime.us-west-2.amazonaws.com/model/global.anthropic.claude-opus-5-6/invoke \
  --aws-sigv4 "aws:amz:us-west-2:bedrock" \
  -u "$AWS_ACCESS_KEY_ID:$AWS_SECRET_ACCESS_KEY" \
  -H "x-amz-security-token: $AWS_SESSION_TOKEN" \
  -H "content-type: application/json" \
  -d '{"anthropic_version": "bedrock-2023-05-31", "max_tokens": 1024, "messages": [{"role": "user", "content": "Tell me a riddle."}]}'
```